**`limit` on List Users**

`limit` is an optional numeric query parameter of the Claude API's beta List Users endpoint, `GET /v1/organizations/users`. It sets how many users appear on one page of results. The default is `20`, the minimum is `1` and the maximum is `1000`. This request asks for 100 members per page:

```bash
curl "https://api.anthropic.com/v1/organizations/users?limit=100" \
    -H 'anthropic-version: 2026-10-21' \
    -H "Authorization: Bearer $ANTHROPIC_API_KEY"
```